Tasks in the Claude Cookbook "Tool evaluation" notebook (September 10, 2025) execute sequentially: the second task starts only after the first has returned its result. A simple Python loop over the loaded task list produces this order, and it collects one result per task. The loop calls `evaluate_single_task(task, tools, i)` on each pass, using tasks that `parse_evaluation_file` loaded from the XML file beforehand. Both calls live in the notebook's `run_evaluation` function.

```python
eval_file = Path(eval_path)
tasks = parse_evaluation_file(eval_file)
results = []
for i, task in enumerate(tasks):
    results.append(evaluate_single_task(task, tools, i))
```